"Clinical Protocol Operations and Statistics" is the Step 4 subskill of the clinical-trial-protocol skill in Anthropic's `anthropics/life-sciences` GitHub repository, stored as `references/04-protocol-operations.md`. It generates Sections 8-11 of a clinical study protocol and gives the subsections of Section 10 a line budget each. Among them, 10.4 Future Use of Stored Specimens and Data gets 30 lines, 10.5 Key Roles and Study Governance gets 40 lines, and 10.6 Safety Oversight gets 50 lines.